# How to confirm that SDK tracing survives a model or platform change

Use these steps before you change the Claude model, platform or API behind an application that relies on OpenTelemetry tracing in the Anthropic SDK, the feature that emits a span for each request the SDK sends.

**Step 1: Set the model question aside.** SDK tracing is available on every model. Editing the `model` value in a Python call like this one has no bearing on whether tracing is available:

```python
client = Anthropic()

message = client.messages.create(
    model="claude-opus-5-6",
    max_tokens=1024,
    messages=[{"role": "user", "content": "Hello, Claude"}],
)
```

**Step 2: Name the API that your code calls.** Availability is stated separately for the Messages API and for Managed Agents.

**Step 3: For the Messages API, any supported platform works.** There are seven: Microsoft Foundry, Amazon Bedrock, Amazon Bedrock (bedrock-runtime), Claude Platform on AWS, the Google managed and Anthropic managed forms of Claude Models on Google Cloud, and the Claude API.

**Step 4: For Managed Agents, check against a shorter list.** SDK tracing of Managed Agents is listed on three platforms, with all models on each:

- Claude API
- Claude Platform on AWS
- Claude Models on Google Cloud (Anthropic managed)

**Step 5: On Google Cloud, read the parenthetical.** The two offerings differ only in the last words of their names. Claude Models on Google Cloud (Anthropic managed) lists Managed Agents alongside the Messages API. Claude Models on Google Cloud (Google managed) lists just the Messages API. A move from the first to the second keeps Messages API tracing available and leaves the set of platforms that list Managed Agents.